`client.Messages.Batches` is the entry point to the Claude Message Batches API in the Anthropic C# SDK. It hangs off an `AnthropicClient` instance and offers three methods that cover the life of a batch: `Create` submits a set of message requests, `Retrieve` fetches the batch again by its ID so that its status can be checked, and `ResultsStreaming` delivers the results.

```csharp
AnthropicClient client = new();
// client.Messages.Batches.Create(...)
// client.Messages.Batches.Retrieve(batch.ID)
// client.Messages.Batches.ResultsStreaming(batch.ID)
```